**The gateway limit in Claude Tag federated agent access**

The gateway limit for Claude Tag federated agent access is 5 registered gateways per organization. Authorization servers draw on the same allowance, because a server's audience address counts as one gateway. The audience address is the value in the connection's **Issuer URL** field, or the server's token endpoint when that field is empty.